The developer of a translation review tool changed two settings on the command that watches the job queue: a longer wait for quiet sessions and more simultaneous commands. Neither had any effect. That command hands each job to a launch script.

In self-hosted Claude Managed Agents (beta), `ant beta:worker poll` ignores both `--max-idle` and `--max-concurrent-calls` when it is used with an `--on-work` script. The first flag is the idle timeout, and the second caps how many of a session's tool calls run at once. Pass them to the `ant beta:worker run` command that your script starts, since that command handles the claimed session.

The poller keeps only the script:

```bash
ant beta:worker poll --on-work ./launch.sh
```

The command started by `launch.sh` carries the limits:

```bash
ant beta:worker run --max-idle 120s --max-concurrent-calls 4
```